**`claude-lock.json`**

`claude-lock.json` is the file in which the Anthropic CLI's `ant apply` records the ID of each Managed Agents resource it syncs. The first run writes it in the directory where the command is run, so run from the repository root. Commit it afterwards. The next run reads it to update the same resources instead of creating duplicates, and a bare `ant apply` reconciles every file it already tracks.